One place to search both Zoom conversations and connected data sources is offered by an AI enterprise search product that is powered by Claude. Its Claude Marketplace listing states the capability as follows: "Search your Zoom conversations and connected data sources in one place." The product that carries this cross-source search is named Zoom Agentic Search.